A junior engineer on her first weekend rotation finds one service's deploy stuck, with a known workaround available, and cannot decide whether to wake its owner. The example deploy-rollout triage reference in Anthropic's On-Call Kit, whose content is fictional and meant to be replaced, sorts such cases in its escalation section. Deploys blocked fleet-wide, or a regression actively hurting users, are page-severity per `ONCALL.md`. One service's stuck deploy with an existing workaround gets a business-hours ping to the service owner. Under that example policy her case falls in the second group, so she would leave a message for working hours instead of paging. If she then saw deploys blocked across every service, or users being actively harmed by a regression, the case would move to page severity.